**Questions About Rendering Live Previews in Claude Managed Agents**

Live previews let a client of the Claude Managed Agents beta display assistant text during generation. A stream opened with `event_deltas[]` emits an `event_start` that announces an upcoming `agent.message`, then `event_delta` events that hold fragments of its text, and finally the buffered (finished) message.

```json
{"type": "event_start", "event": {"type": "agent.message", "id": "sevt_01abc..."}}
{"type": "event_delta", "event_id": "sevt_01abc...", "delta": {"type": "content_delta", "index": 0, "content": {"type": "text", "text": "Here is the summary"}}}
```

**How do the fragments relate to the finished message?**
Group them by `(event_id, index)` and join them in arrival order. The result is guaranteed to be a prefix of `content[index].text` in the buffered `agent.message`.

**Will the joined text equal the final text?**
Not necessarily. Previews are best effort, and a server under load may shed deltas for an event.

**Can shedding leave a hole in the middle of a sentence?**
No. The client gets a contiguous prefix, and after that no more deltas arrive for the event. The preview can end early, but it does not skip ahead.

**Is the reply itself cut short when deltas are shed?**
The buffered `agent.message` still arrives complete. For that reason an accumulated preview must never be treated as final: discard it and render the buffered content.

**Could a second `event_start` reset my buffer?**
One connection emits at most one `event_start` per `event_id`.

**When can the buffer be released?**
Release it when the buffered event arrives, since that is the last thing the connection delivers for that `id`. If the turn errors or is interrupted, the buffered event may never come, so close the preview on `span.model_request_end` instead.